**Q: One codebase, two deployments: Claude API and Amazon Bedrock. How should each declare computer use for Claude Fable 5.2?**

On the Claude API, and on every other platform except Amazon Bedrock, a `tools` entry of type `computer_20251124` returns a 400 error with Claude Fable 5.2. Declare the `computer_toolset_20260801` toolset there. Send the entry without a `name` or display dimensions, drop the beta header, and update your agent loop for the toolset.

Amazon Bedrock is the exception. Claude Fable 5.2 and Claude Mythos 5.2 accept the earlier `computer_20251124` tool on it. If you call the InvokeModel API, put the beta value in the `anthropic_beta` array of the request body:

```json
"anthropic_beta": ["computer-use-2025-11-24"]
```